**Does enabling thinking on the Claude API leave the rest of my request unaffected? Also hoping that hiding the reasoning text makes it cheaper.**

Neither holds. Certain limits apply to requests that use thinking, so check an existing request against them when you add the `thinking` field. `max_tokens` also covers more than the answer: it's a hard limit on thinking and text together. While thinking is active, the API adds a system prompt that supports it.

As for hiding the text, the thinking configuration has defaults for how the thinking is displayed, and the bill is the same for every `display` value. Thinking tokens are billed as output tokens whether or not the response shows them. To spend less, try a lower effort level and compare quality on your own prompts.